**Q: I want to spend less on my Claude API agent, but I don't know which model I can get away with. Is there a systematic way to find out?**

Build a model-and-effort ladder. The `effort` parameter scales how many thinking and tool-use tokens a model spends without changing which model runs. Run one fixed eval against each rung in descending order: Opus at high, medium and low effort, then Sonnet at high, medium and low, then Haiku. For every rung, record the pass rate, the number of requests and the cost per task. The configuration you want is the cheapest one that still clears your quality bar. Set `effort` explicitly on each Opus and Sonnet rung, because defaults differ by model, and take the savings from caching, batching and token management before changing models.